By default, a Claude Agent SDK session in `plan` mode lets auto mode's classifier review certain calls in place of your `canUseTool` approval callback. To disable that review, use your user settings or the `settings` option of `query()`, and set `useAutoModeDuringPlan` to `false` there. Sessions such as those on a cloud provider can have the review off as well, starting February 16, 2027, when they run Claude Code v2.1.348 or later.